**Which request form to use when validating an external key**

An administrator who wants proof that a configured KMS key works uses the Validate External Key endpoint from the Claude API's beta organization API. It checks an external key config against the customer's KMS. The request can be sent in two ways, depending on where the organization runs.

**Direct Claude API.** Send the POST to `api.anthropic.com` at `/v1/organizations/external_keys/{external_key_id}/validate` and authenticate with an Anthropic API key in the `Authorization: Bearer` header.

**Google Cloud (Anthropic managed).** Send the POST to `claude.googleapis.com`, with the Google Cloud project in the URL, and authenticate with a gcloud application-default access token instead of an Anthropic API key:

```bash
curl https://claude.googleapis.com/v1/projects/$ANTHROPIC_GOOGLE_CLOUD_PROJECT/locations/global/claudeOrganization/invoke/v1/organizations/external_keys/$EXTERNAL_KEY_ID/validate \
    -X POST \
    -H 'Content-Length: 0' \
    -H 'anthropic-version: 2026-10-21' \
    -H "Authorization: Bearer $(gcloud auth application-default print-access-token)"
```

The Google Cloud URL places the usual API path after a prefix of `/v1/projects/$ANTHROPIC_GOOGLE_CLOUD_PROJECT/locations/global/claudeOrganization/invoke`.

Some parts do not change between the two forms. Both identify the key through the single path parameter `external_key_id`, the External Key's ID, which is a string limited to a length of 2048. Both are POST requests with an empty body. Both may include the `anthropic-version` header, an optional string shown here as `2026-10-21`.